The Claude brand unification of September 16, 2025 updated naming and URLs across Anthropic's developer platform and documentation, but it left the developer interfaces alone. API endpoints, headers, environment variables, and SDKs all remained the same. Existing integrations therefore continued working without any changes after the rebrand.